**Q: What size should my MCP app server aim for when it returns table data, and what should it give up first if the data won't fit?**

The payload-budgeting reference of the `build-mcp-app` skill, in the mcp-server-dev plugin, recommends capping your own tool-result payload at about 130KB and degrading in a fixed order:

1. Ship full rows when `JSON.stringify(rows).length` is under the cap.
2. Prune columns to those the rendering spec actually references. The spec is the description the widget uses to draw the data.
3. Truncate rows only as a last resort.

Unused columns go first and rows go last. The purpose is to stay below the host's own cap, since an oversized result is replaced with a file-pointer string that the widget cannot parse.